**Does the Claude Admin API normalize project tag names and values, or do I have to?**

You have to. In the project tags beta, matching is exact and case-sensitive. Every name that you send in `tags` must equal the `key` of one of your tag keys, so `Region` doesn't match a tag key whose `key` is `region`. Values are compared the same way, which makes `EMEA` and `emea` different values.

Unicode adds a less visible case. If the same text is encoded in two Unicode forms, such as an accented letter stored as one character or as a letter plus a combining mark, the API counts two values. Settle on one form in your own code before sending.